**Our chat UI lets people keep typing after the agent's spend cap is hit. Do those messages queue up until we add funds?**

They don't queue; they are rejected. While a Claude Managed Agents session (beta) is at or over its budget, any event that would start new work, `user.message` included, fails with a 400 error that names the accepted events. Only four are accepted, and each settles work already in progress:

- `user.tool_confirmation`
- `user.tool_result`
- `user.custom_tool_result`
- `user.interrupt`

The session signals the pause by going idle with a `stop_reason` of `budget_reached`, which is the cue for your UI to hold new input. To continue, update the session to change the budget or remove it. Removal can't be undone for that session.